Getting Claude to answer from peer-reviewed research, with citations a reader can check and DOI (digital object identifier) links to the cited works, is the stated purpose of one connector in the Claude marketplace. That connector is Wiley Scholar Gateway. Its listing claims that adding it lets Claude ground what it writes in peer-reviewed sources and attach verifiable references to the response.